**Why the gateway won't start with partly guarded Bedrock upstreams**

Failover in the Claude apps gateway can pass a request from one upstream, or inference destination, to the next. If one Amazon Bedrock upstream had a guardrail and another lacked it, a failed-over request could reach the unguarded one. The gateway prevents this by refusing to start on such a configuration. The fix in `gateway.yaml` is to put a `guardrail` block (available since Claude Code v2.1.281 on the gateway server) on each `provider: bedrock` upstream, or to remove it from all of them.